**Params of `tasks/input_response`**

`tasks/input_response` carries the client's answers to a Task in the persistent workflow example of Model Context Protocol proposal SEP-2322 (Multi Round-Trip Requests, created 2026-02-03). Its params hold `inputResponses`, keyed like the input request (`echo_input`), and a `_meta` entry that identifies the task:

```json
{
  "jsonrpc": "2.0",
  "id": 4,
  "method": "tasks/input_response",
  "params": {
    "inputResponses": {
      "echo_input": {
        "action": "accept",
        "content": {
          "input": "Hello World!"
        }
      }
    },
    "_meta": {
      "io.modelcontextprotocol/related-task": {
        "taskId": "echo_dc792e24-01b5-4c0a-abcb-0559848ca3c5"
      }
    }
  }
}
```

SEP-2322 is Final and preserved for history, so the current MCP specification governs implementation.